**For debugging, I'd like to print the API key stored in my vault and compare it with the one in the provider's dashboard. Which call returns it?**

None does. Secrets in a Claude Managed Agents (beta) vault, the workspace's credential store, are write-only. Reading a vault gives you metadata only, never the secret values. That applies to anyone with the developer role or above in the API workspace: they can read the metadata, but not the secrets.

If you suspect the stored key is wrong, skip the comparison and overwrite it. Secret values can be updated on an existing credential, so write the known-good key from the provider into the credential again. Credentials aren't validated until session runtime, so a session is where you learn whether the key works.